**Our Claude Code plugin's eval suite has grown, and I'd like to run just a subset, like the smoke tests. Is there a filter?**

`claude plugin eval` has two. `--case <glob>` matches against case names, and `--tag <tag>` keeps cases by tag. When you give several tags, a case is kept if it has any one of them; it doesn't need all of them.

```bash
claude plugin eval . --case "changelog-*"
claude plugin eval . --tag smoke
```

Tags come from the case itself, for example `tags: [smoke]` in its `case.yaml`. Write the target (`.` above) before `--tag`, because that option takes a list and would read a following target as another tag.